Auditing a customer's link history from code, in the Claude Platform OAuth beta, starts with `GET /v1/user_profiles/{id}`. You can see at most 100 of the profile's connections to your app, whether the status is `connected`, `disconnected` or `not_connected`; they are in `oauth_connections.data`. If some might be missing, `truncated` is set. For a `disconnected` profile, the moment that the final connection ended is in `last_revoked_at`.